`reference_loop/loop.py` is a file in Anthropic's single agent loop kit (anthropics/single-agent-loop-kit). It contains a small single agent loop that is meant to be read and copied from. The loop includes six features: parallel tool batches, skills on demand, tool search, budgets, a write gate and an optional verifier.